Active but not open to everyone: that describes two models that Claude in Amazon Bedrock serves through the Messages API on `bedrock-mantle`. They have limited availability, and using them requires verification. The models are Claude Mythos 5, requested as `anthropic.claude-mythos-5`, and Claude Mythos 5.1, requested as `anthropic.claude-mythos-5-1`. Anyone after Claude Mythos 5.2 has to change endpoints, because `bedrock-runtime` is the only Amazon Bedrock endpoint that serves that version.